**Q: I'm a regular member on our Claude Enterprise plan and I lead the sales team. Can I run a smart report, or is that only for admins?**

It isn't strictly admin-only. Smart reports, which analyze how a team uses Claude, first have to be turned on for the Enterprise organization, since they are off by default. After that, Primary Owners, Owners, Admins, and custom roles with analytics view access can create and view reports.

The other route is delegation. A delegate with scoped access can create and view smart reports too, but only for the groups, departments, or cost centers assigned to them. If you were assigned the sales group, you could report on sales and not on finance. A Primary Owner, Owner, or custom role with both Analytics and Identity & Access permissions can delegate that access to you.